**Does the advisor model know about its token cap?**

*In my experience an output limit is a blind cutoff. If I set `max_tokens` on the Claude API advisor tool, is the advisor aware of the limit at all?*

It is informed. The advisor tool (beta) lets the executor, your request's main model, consult a more capable advisor model. When the tool definition includes `max_tokens`, the server emits a remaining-tokens budget block in the advisor's prompt, so that the advisor shapes its output toward the cap. The server adds this block for you. The cap covers thinking plus text per call and can still be reached, in which case the result block has `stop_reason: "max_tokens"` and the advice gets a truncation note.